A veterinary clinic network keeps its appointment system in Ruby, and a newer imaging service is being written in Rust. Both need to send text to Claude and get answers back, and the lead developer wonders whether each language means hand-building HTTP calls.

It does not. Anthropic publishes client SDKs, which are its general-purpose clients for the Claude Messages API, in eight languages: Python, TypeScript, C#, Go, Java, PHP, Ruby, and Rust. The rule is to pick the SDK that matches the language of the code making the call. The appointment system therefore uses the Ruby SDK, published as `anthropic` on RubyGems, and the imaging service uses the Rust SDK, published as `anthropic` on crates.io.

One difference matters for planning: the Rust SDK is in beta. It is the only one of the eight client SDKs that carries that label.